A bank's intranet team is building a recognition wall that names colleagues who earned a badge on Claude Academy, Anthropic's site of courses on using Claude, along with the date. Today people email their badge news to an editor, and many forget.

The Admin API holds the answer for Claude Enterprise organizations without HIPAA readiness enabled. Each enrollment, meaning one member's record in one course, has a `badge_issued_at` field that tells whether the member got the course's badge and when. A sample value is `"2026-10-08T18:04:10Z"`.

The spelling depends on the SDK language. C# and Go use `BadgeIssuedAt`, Java uses `badgeIssuedAt()`, and PHP uses `badgeIssuedAt`. The team's wall is a Java service, so it calls `badgeIssuedAt()` on each enrollment. To learn whether someone completed a course, the team would check that `status.type` is `completed`, because some courses have no badge.